**Remove User and Sign Out User compared**

The Claude platform's beta organization Users API offers two actions that are easy to confuse. Both address a single member by `{user_id}`, but one ends the membership and the other leaves it in place.

| | Remove User | Sign Out User |
|---|---|---|
| Method | `DELETE` | `POST` |
| Path | `/v1/organizations/users/{user_id}` | `/v1/organizations/users/{user_id}/sign_out` |
| Purpose | Removes a member from the organization | Signs a member out of Claude everywhere |
| Membership afterward | The person is no longer a member | The person is still a member |

Remove User has a one-line description: it takes the member out of the organization. Sign Out User has three documented effects, and they differ in reach.

The first two extend beyond the organization that makes the request. Sign Out User ends the member's sign-in sessions, and it removes their trusted devices. Both apply wherever the member uses Claude, which includes other organizations and individual plans. An administrator who signs out someone who also has an individual plan ends that person's sessions there as well.

The third effect is stated for one organization. The OAuth tokens issued to the member for this organization are ended, with the result that apps such as Claude Code must sign in again.

An administrator who wants a person gone from the organization calls Remove User. One who wants the person to stay a member but be signed out of Claude calls Sign Out User.